# Design note: who controls organization content in Claude's directory

Claude's unified directory puts skills, connectors and plugins in a single place, sparing users from switching among separate menus to find and install what customizes Claude. For Team and Enterprise plans, the directory doubles as the home for skills and plugins that have been published to the organization. Owners hold several controls over that organization content.

**Entry into the directory.** The Publishing setting decides whether people can publish to the directory. An organization owner who wants members to publish skills opens Organization settings > Plugins & skills, goes to the "Policy" tab, and sets Publishing to either Open or Requires review.

**Removal from the directory.** On Team and Enterprise plans, the "Your organization" tab of the Skills directory contains the skills available organization-wide. A member can't fully delete those skills from their own list. Taking them out of the directory is reserved for an organization owner.

**A path that avoids the directory.** Skill sharing is distinct from Publishing. Through it, people hand skills and plugins to specific colleagues, and nothing gets published to the directory in the process. When a member wants a teammate or two to have a skill, sharing serves that need, while publishing is the route for making a skill available to the entire organization.